**First time setting up an MCP tunnel here. We'll end up on Kubernetes, but I'd like to see something work on my laptop first. Where do I begin?**

Begin with the quickstart, which is the shortest route to a working tunnel: Docker Compose plus a sample MCP server. MCP tunnels on Claude Platform are a research-preview way to connect a workspace to private Model Context Protocol (MCP) servers, and newcomers should get one running locally before configuring a production deployment. After that, the deployment target decides the tool. Install with the Anthropic Helm chart on a Kubernetes cluster, which fits your eventual setup. Docker Compose is the choice for a single host such as a VM, or for local testing.